The Claude changelog entry of December 21, 2026, in which Anthropic announced that users can choose a model and effort level in Claude Duet, carried an image of the Claude Duet settings on a green background. In that image, the Model setting read Opus 5.6 and the Effort setting read Default.